Recovering from a wrist injury, Olu wants to speak his prompts to Claude Code on both his MacBook and his Windows desktop. On each machine, the attempt ends with `Microphone access is denied`.

Voice dictation in the Claude Code CLI records from a local microphone, and the terminal needs permission to use it. The permission is granted in system settings, in a different place on each operating system:

- **macOS**: open System Settings → Privacy & Security → Microphone and enable the terminal app.
- **Windows**: open Settings → Privacy & security → Microphone and turn on microphone access for desktop apps.

Granting access is the first half of the fix. On either platform, Olu then goes back to Claude Code and runs `/voice` again, which performs a microphone check when it enables dictation.